**I've tried telling Claude "make it look nicer" and the results barely change. What prompting approaches actually work for UI design?**

The Claude Cookbook's frontend aesthetics guide from October 2025, whose example code uses `claude-sonnet-5-5`, reported three strategies that consistently produced better designs in its authors' experiments:

1. **Guide specific design dimensions.** Direct Claude's attention to typography, color, motion and backgrounds individually.
2. **Reference design inspirations.** Suggest sources such as IDE themes or cultural aesthetics, without being overly prescriptive.
3. **Call out common defaults.** Tell Claude explicitly to avoid its tendency toward generic choices.

"Make it look nicer" uses none of the three. A stronger request says something about each dimension, points to an inspiration, and names the generic choices you don't want to see.